**Q: I'm new to permission modes. In `auto` mode, does Claude know what I've blocked, or does it only find out by trying a tool and getting refused? I'm on the TypeScript Agent SDK.**

From version 0.3.353 on, Claude is shown your blocks. That release of the Claude Agent SDK for TypeScript changed the `auto` permission mode to show Claude two things: the block rules from settings and the patterns in `disallowedTools`. The change applied on every provider.

The stated purpose was that Claude runs into those rules less often. "Less often" is the claim, so your app should still expect an occasional blocked call in `auto` mode.